Mei, a consultant who switches between machines, opens sessions from the Cloud tab of Claude Code in VS Code. She can't tell which entries are Remote Control sessions, one session won't open, and another that she just teleported to her laptop has vanished from the list.

Claude Code 2.1.333 addressed each point. In the Cloud tab, Remote Control sessions are labelled, a refused open says why it was refused, and a failed open links to claude.ai. The missing entry is expected behavior: the Cloud session list keeps hiding a newly teleported session for as long as its local copy exists. Mei's session has a local copy on her laptop, so it stays out of the Cloud list while that copy remains.